**Which form should I use? Two choices in C# Files API code**

Working with the Claude Files API from Anthropic's C# SDK involves one decision about how file content goes out and another about how it comes back. Both concern methods on `client.Files`, whose parameter and result types, such as `FileUploadParams` and `FileMetadata`, are declared in `Anthropic.Models.Files`.

**Sending: implicit conversion or an explicit `BinaryContent`?**

The `File` property of `FileUploadParams` holds a `BinaryContent`, the SDK's wrapper for file bytes.

- *You only have bytes to hand over.* A `Stream` or a `byte[]` converts to `BinaryContent` implicitly, so no wrapper needs to be written.
- *You want to set the file name or content type.* Build the object yourself and fill in `Stream`, `FileName` and `ContentType`:

```csharp
var content = new BinaryContent
{
    Stream = File.OpenRead("doc.pdf"),
    FileName = "doc.pdf",
    ContentType = new("application/pdf"),
};
```

**Receiving: a string or a stream?**

`client.Files.Download` takes a file ID and yields an `HttpResponse`, not the content itself. The body must then be read in one of two ways.

- *You want the content as text in a variable.* Call `ReadAsString()`.
- *You want the content written to disk.* Call `ReadAsStream()` and copy the result into a file:

```csharp
using System.IO;
using Anthropic;

AnthropicClient client = new();

using var download = await client.Files.Download("file_011CNha8iCJcU1wXNR6q4V8w");
await using Stream body = await download.ReadAsStream();
await using FileStream target = File.Create("output.csv");
await body.CopyToAsync(target);
```

Here the response is held by `using`, while the body stream and the destination file are held by `await using`, so each of the three is disposed when the scope ends.